A deploy pipeline at a ticketing platform used to repoint Claude API traces at a fresh collector for each environment. The step authenticates with an Admin API key. It can still list the collectors, but it can no longer change them.

The cause is a December 9, 2026 change to telemetry destinations, the endpoints that receive exported telemetry. API keys from the Claude Console, including Admin API keys, were restricted to viewing and testing them. Adding, changing, disabling, or deleting a destination takes one of three routes:

- the Claude Console
- signing in to the `ant` CLI as an admin
- a service account's `org:admin` token

For an unattended pipeline, the service account token is the natural choice. With a sign-in or a token, leave `ANTHROPIC_API_KEY` unset, so remove that variable from the step's environment.